An untested skill saves no time, because its owner keeps running it manually and checking each result; an owner who has watched it reproduce a known-good answer will put it on a schedule. That reasoning explains a test step in Anthropic's Small Business plugin: run the new skill on a case with a known answer, preferably the exact walkthrough case, and place its output beside what the owner got by hand. A mismatch means fixing and running again, never accepting a near-miss. The step is part of the `build-agent` skill.